# Code review: a shared onboarding script for Claude Code

A pull request adds this snippet for every developer on a Team plan and proposes reusing it in CI:

```bash
# append to your shell profile
export ANTHROPIC_API_KEY="<console key>"
# if you see any login error anywhere, run /login
```

**Comment on the export line.** These developers are meant to use their subscription. Once approved, an `ANTHROPIC_API_KEY` in the environment sends Claude Code's requests through that key instead, which can surface as `Credit balance is too low`. The same holds on Pro, Max, Ultra, and Enterprise plans. Please drop the line. Anyone who already applied it should run `/status`, check the `API key` row, remove the line from the shell profile, and then run:

```bash
unset ANTHROPIC_API_KEY
claude
```

Those who have not yet signed in with their subscription finish with `/login`.

**Comment on "anywhere".** The advice does not fit sessions that the Claude Desktop app runs, such as the Code tab or Cowork. There the error reads `Authentication required · Sign in again to continue`, and the user signs in again from the app.

**Comment on CI reuse.** `/login` is interactive, so it cannot help in CI or other automation where interactive login is impossible. Configure an `apiKeyHelper` script there; it fetches a key at startup.

**Suggested addition.** Tell readers that an authentication error means Claude Code cannot prove who they are to the API, and that `/status` displays the active credential whenever they run it.